The auto mode classifier in Claude Code is a model that reviews Claude's actions in place of the user. Its requests can run on a model other than the one chosen with the `/model` command, so the `/model` selection doesn't necessarily tell you which model performs the review. Each of Claude Code's own classifier requests carries a portion of the session transcript together with the pending action, and that exchange adds one round-trip before the action executes.